**Q: My understanding is that in the Claude Code Migration Kit an agent doesn't stop and wait when no rule covers its case. Correct?**

Correct. That situation falls under the UNKNOWN rule in the kit's rulebook template, `templates/RULEBOOK.md`. It applies when a case is decided by neither the rulebook's table of canonical construct mappings nor the inventory, the per-site lookup of decisions.

The agent then does three things. It translates to the most conservative representation the target language offers, marks the spot `TODO(port):` with the open question, and keeps moving. The marker is greppable, so the question stays in the queue for later steps. The template states the principle this way: "UNKNOWN is an answer; a stalled batch is not."